Tomasz moved his company's Claude Code sign-in service from ECS to a Kubernetes cluster and assumed the ECS task role would come along. It doesn't apply there. On Amazon EKS, Claude apps gateway gets its Amazon Bedrock credentials through IRSA, which ties an IAM role to a Kubernetes service account, rather than through the ECS roles.

IRSA needs a role whose trust policy federates on the cluster's OIDC provider and is scoped to `system:serviceaccount:claude-gateway:gateway`, meaning the `gateway` service account in the `claude-gateway` namespace. Tomasz doesn't have to write the role by hand. The `eksctl create iamserviceaccount` command creates it, attaches the policies, and annotates the service account with the role ARN. This setup belongs to the gateway's AWS example, a working example for customer-managed infrastructure rather than a supported production deployment.